**Q: My rate-limit report buckets rows by `group_type` from Anthropic's Admin API. Filtering still works, yet every row now lands in "unknown". I thought that field was stable?**

It changed in responses only. On API version `2026-10-21`, the default in newer SDK and `ant` CLI releases, rate limit responses drop `group_type` and carry the value at `group.type`, nested inside a `group` object. No error signals the removal.

The change applies to listing organization rate limits (`GET /v1/organizations/rate_limits`), listing workspace rate limits (`GET /v1/organizations/workspaces/{id}/rate_limits`), and the response you get when setting a workspace's limits.

Your filter keeps working because the `group_type` query parameter is unchanged. Leave the request as it is and update the bucketing code to read `group.type`.